**Dashboard brief: four panels for a multiagent fleet on Claude Managed Agents (Java)**

A Java team runs scheduled multiagent sessions on Claude Managed Agents (beta), with async tools and an MCP server that uses OAuth. This brief maps each dashboard panel to the data that feeds it.

**Panel 1, "Reached a budget or terminated."** Count the `session.budget_reached` and `session.status_terminated` webhooks. They cover sessions that reached a budget or terminated.

**Panel 2, "Never started."** A scheduled run can fail before any session exists. The `deployment_run.failed` and `deployment.paused` webhooks report runs that fail to start a session. Show `vault_credential.refresh_failed` alongside them, which reports MCP OAuth credentials that cannot refresh.

**Panel 3, "Denied or paused calls."** This panel reads events, not webhooks. On `agent.tool_use`, `agent.mcp_tool_use`, and `agent.custom_tool_use` events, the `evaluated_permission` field shows calls the server denied or paused. In Java, as in PHP, the name is `evaluatedPermission`; a C# or Go port would use `EvaluatedPermission`. Because the sessions are multiagent, the collector also lists each thread's events.

**Panel 4, "Running but waiting."** Do not color every `running` session green. In a session with async tools, or one with workflow runs open, a tool call can wait for the team's answer while the status stays `running`. The service should answer each call as its event arrives, and since this fleet uses async tools, the collector also checks `running` sessions for calls that are waiting.